A procurement specialist asks Claude, in a Slack channel shared with a packaging supplier, to recall the ordering conventions it saved for the whole workspace. Claude can't retrieve them. Later, the supplier's sales rep asks Claude to record a new delivery date, and Claude does so.

Both results follow from how Claude Tag's memory works in a Slack Connect channel, which is a channel your Slack workspace shares with another company. Claude's only memory there is that channel's own notes. It can read and change those notes at the request of anyone it answers, including the other company's people. Workspace notes are out of reach: Claude can't read them or save to them from that channel.

If she wants the conventions remembered there, she can ask Claude to add them to the channel's notes, which the supplier's staff can also have Claude read or change.